**Can a mouse drag in the Claude Messages API's `computer` toolset happen with Shift or Ctrl held down?**

It can. The `left_click_drag` action takes a `ComputerLeftClickDragInput` object, which drags the cursor from `start_coordinate` to `coordinate` and also has a `text` field. That field is an optional, nullable string naming a key combination to hold down during the action, for example "ctrl", "shift" or "ctrl+shift". Despite its name, `text` here describes keys held during the drag and not characters to type. A drag with both Ctrl and Shift held looks like this:

```json
{
  "start_coordinate": [120, 300],
  "coordinate": [480, 300],
  "text": "ctrl+shift"
}
```